**Q: We push Claude Desktop config through MDM. After copying a user's data to a new device, his tasks and projects are missing. Ownership and `ant-did` look fine. Is there a config key I should compare?**

Compare `deploymentOrganizationUuid`. For Claude Desktop on third-party (3P) devices that get their configuration from MDM, open the managed configuration of the old device and of the new one. Two states are acceptable: both configurations set `deploymentOrganizationUuid` to the same value, or neither of them sets it. Different values fail the check, and so does a key that's present on only one device. This comparison is for MDM. On devices configured through the Enterprise Admin Console, you check the organization name in the account menu instead.